**Choosing the thinking mode that a self-hosted Managed Agents server requests**

A self-hosted Claude Managed Agents server can request either `adaptive` or `enabled` thinking from a model, and the choice is made per model ID. The `enabled` mode is the one that the server pairs with a budget, expressed as a number of tokens. Both values live in the model's entry under `models.settings`, the file-only setting that modifies the model catalog. The token budget goes in `thinking_budget`, and the mode goes in `thinking`.